Wei's logistics company reaches Claude Code through Amazon Bedrock. He types `/code-review ultra`, expecting the deeper cloud review a friend at another firm described, and notices that the review runs in his own session.

This is the intended behavior. The `ultra` argument normally starts ultrareview, Claude Code's deeper review in the cloud, but ultrareview isn't available on three providers: Amazon Bedrock, Google Cloud's Agent Platform, and Microsoft Foundry. On any of them, `/code-review ultra` makes Claude Code run a local review in the session instead.

Wei still gets findings, but they come from the local review, in which Claude looks for correctness bugs in the changes on his branch. Typing plain `/code-review` is the direct way to ask for that review. Ultrareview requires authentication with a claude.ai account, among other requirements.